**Why an approval can stop counting in pr-review-crew**

If a reviewer approved a pull request and new commits then changed its head, the earlier approval no longer counts, because it applies to an older head. Likewise, when a reviewer who approved later requests changes, the approval is withdrawn. A bot's approval is never counted at all. Anthropic's pr-review-crew quickstart, a crew of Claude agents that reviews pull requests, applies these rules in its approval check, `review-crew / people`.